"Make it faster" is all a developer types after `/claude-api latency-optimize` for an email drafting tool built on the Claude API. She has no number in mind and hasn't mentioned unusually slow drafts. In that case the workflow's default focus is the typical wait with no numeric target. The typical wait is the median, or p50: the middle request, where half are faster and half slower.

The workflow states this as an assumption and carries on. The default changes when the developer speaks of slow outliers, a deadline or a target. Had she complained that an occasional draft takes far too long, p90 (the slowest 1 in 10) or p99 (the slowest 1 in 100) would be the candidates. She can pick one under the question "Which requests?" or give a numeric target in the free-text answer.